The type of `VaultIDs`, a field of the Go SDK's beta struct `anthropic.BetaSessionNewParams`, is `[]string`. Because it is a slice, a Claude Managed Agents session can list a single vault ID or several of them. A vault stores credentials, and the vaults attached this way contain the credentials for the MCP server URLs that the session's agent declared.

```go
session, err := client.Beta.Sessions.New(ctx, anthropic.BetaSessionNewParams{
    Agent:         anthropic.BetaSessionNewParamsAgentUnion{OfString: anthropic.String(agent.ID)},
    EnvironmentID: environment.ID,
    VaultIDs:      []string{vault.ID},
})
```